**Q: Am I right that the legal-clinic plugin's drafting templates go beyond immigration and housing, into things like custody and debt collection?**

They do. The common template set of the draft skill, in the legal-clinic plugin of Anthropic's claude-for-legal repository, has three further practice areas.

For family law it covers the protective order petition, custody declaration, motion to modify and financial affidavit. For consumer law it covers the debt validation letter, FDCPA demand letter, answer to collection complaint and motion to vacate default. Under general litigation it lists a motion template, a notice of appearance and a certificate of service.